User scope and local scope are two of the three install scopes for a Claude Code plugin, and both enable the plugin for you alone. User scope turns the plugin on in every project on the machine, and Claude Code records it under `enabledPlugins` in `~/.claude/settings.json`. Local scope turns the plugin on only in the repository you are working in, and the entry is stored in that repository's `.claude/settings.local.json`. The third option, project scope, covers everyone who works in the repository.